**Glossary: identifiers and credentials in signing in with Claude (beta)**

Signing in with Claude is a Beta Service whose endpoints, parameters, and behavior can change. An OAuth app for it, created in the Claude Console, involves several values that are easy to confuse.

**Client ID.** The app's identifier, shown on its page in the Console. It is public.

**Confidential client.** An app whose back end, a server that you run, authenticates it. It uses one of two methods, a client secret or a client assertion, and either one is set up on the app's **Client authentication** tab.

**Client secret.** A credential that you get by clicking **Create client secret** and following the prompts. The Console displays it a single time, so copy it right then. It belongs on the back end and never in source code.

**Client assertion.** A short-lived signed JWT, the method known as `private_key_jwt`. The back end sends it to prove that a request to `auth.claude.com` comes from your app.

**Identity provider.** The issuer that signs the back end's tokens and issues it client assertions. AWS, Google Cloud, and Kubernetes are examples. To add one, click **Register a new issuer**, complete the fields, and click **Register**.

**Federation issuer.** A role that another OpenID Connect (OIDC) provider can fill, on the condition that it lets you set the audience of the JWT.

**User identifier (`sub`).** The value that identifies a signed-in person to your app. Every OAuth app receives its own `sub` for the same person, so signing someone in through two apps can leave them with two accounts. Keep sign-in on one production app for as long as the integration exists. This value is separate from the `sub` claim inside a client assertion, which belongs to your back end's token.